**Bedrock + Claude Opus 4.6: which endpoint, which ID?**

Use the `bedrock-runtime` endpoint. That is where Amazon Bedrock serves Claude Opus 4.6, through the InvokeModel and Converse APIs. The model ID follows Bedrock's naming style:

```
global.anthropic.claude-opus-4-6-v1
```

Copy it exactly, including the `global.anthropic.` prefix and the `-v1` suffix. The shorter ID `claude-opus-4-6` belongs to the other platforms: the Claude API, Microsoft Foundry, Claude Platform on AWS, and both the Google managed and Anthropic managed versions of Claude Models on Google Cloud. Amazon Bedrock (bedrock-runtime) is the only one of the six platforms where Claude Opus 4.6 has a different ID, so check this value first when you adapt code written for another platform.